**A "shrink history now" button stops working**

A tabletop role-playing game with an AI narrator lets players condense a long campaign at will. After the developer moves the game to server-stored conversations, pressing that button produces a 400 error.

The button uses compaction on demand, and the new setup uses message threads (Messages API beta, `thread` parameter, header `message-threads-2026-08-12`). Threads don't support compaction on demand. A request with `thread` returns 400 in two cases: it sets the `compaction` parameter, or it sends a `compaction` block that has a `signature`. A `signature` is added only by compaction on demand, so signed blocks come from that feature.

Requests that do either thing must go out as the full conversation without `thread`. The feature's beta header, `compact-2026-09-04`, is still allowed on a thread, so the game doesn't need to strip it from threaded requests.